# Authentication without a user in the Model Context Protocol

The standard authorization flow of the Model Context Protocol (MCP) is built around a person. A browser opens, the user logs in, and the user grants permission for the client to access an MCP server. This arrangement suits humans well, but it breaks down when a program has to connect and nobody is present to approve anything.

The OAuth Client Credentials extension solves that problem. Its identifier is `io.modelcontextprotocol/oauth-client-credentials`, and it adds to MCP the OAuth 2.0 client credentials flow defined in RFC 6749, section 4.4. The result is machine-to-machine authentication: an automated system can connect to an MCP server with no interactive user authorization.

What changes is whose credentials are presented. Instead of delegated user credentials, the client uses application-level credentials, which identify the application itself. It proves its identity directly to the authorization server, the service that issues access tokens, and receives an access token with no browser redirect and no user interaction.

Two formats of application-level credential are supported:

- **JWT Bearer Assertions** are the recommended format. The client presents a signed JWT as its proof of identity.
- **Client secrets** are a `client_id` paired with a `client_secret`, and they are supported for simpler deployments.

The preference for JWT assertions rests on two properties. An assertion is short-lived, and using one does not require the client to transmit its signing key. A client secret, by contrast, is sent to the authorization server's token endpoint as part of the token request.